# Decision guide: listener, tokens and account for a Claude Code self-hosted runner

The self-hosted runner executes Claude Code cloud sessions on your hosts, as part of self-hosted environments (public beta, Team and Enterprise plans). Four questions settle what it exposes and whom it serves.

**Do you need health checks or metrics?** The runner serves `/healthz` and `/metrics` on port `8080` by default. Choose another port with `--health-port <port>` or `SELF_HOSTED_RUNNER_HEALTH_PORT`. If you need neither endpoint, port `0` disables the listener.

**Where will those requests come from?** By default the listener is available on every network interface. When only processes on the same host use it, pass `--health-host 127.0.0.1` to serve both endpoints on `127.0.0.1` only. That flag requires Claude Code v2.1.341 or later and has no environment variable.

**Must tokens work without the self-hosted Agent Proxy?** The Agent Proxy is the service whose `https://` URL you give the runner through `--agent-proxy-url`. Passing `--no-agent-proxy-session-tokens`, or setting `SELF_HOSTED_RUNNER_NO_AGENT_PROXY_SESSION_TOKENS=1`, makes the runner register directly. The runner and its sessions then hold tokens that also work without the proxy. The option is off by default, so leave it off unless you want that result.

**Do you know in advance whose sessions the runner will handle?** If so, `--lock-to-account <id>` (`SELF_HOSTED_RUNNER_LOCK_TO_ACCOUNT`) pre-locks it at startup to an email address or `user_...` ID in the environment's organization. Left unset, the runner locks on its first session. Skip the flag for a runner that should take Claude Tag channel sessions, because those have no account and a pre-locked runner never picks them up.